Polling or streaming: a client has two ways to read what happens in a Claude Managed Agents (beta) session. Polling fetches events page by page from `GET /v1/sessions/{session_id}/events`, the operation called ListEvents. Streaming receives them over server-sent events (SSE) from `GET /v1/sessions/{session_id}/events/stream`, called StreamEvents. Traffic in the other direction, from client to session, uses the polling path with a different method: `POST /v1/sessions/{session_id}/events`, known as SendEvents. All three need the `anthropic-beta: managed-agents-2026-04-01` header.